**Git MCP server compared with the GitHub MCP server**

The Git MCP server and the official GitHub MCP server are two Model Context Protocol (MCP) servers that a Claude Agent SDK agent can use, and they serve different jobs. The Git server offers 13 tools for local operations on a repository, such as examining commit history, checking file changes, creating branches and committing. The GitHub server offers over 100 tools for full platform integration, and it lets an agent automate complex GitHub workflows that would typically require multiple manual steps.